Faculty who need to rethink assessment now that students can use AI get that help at Syracuse University through an educational series, by the account of Chief Digital Officer Jeff Rubin. Speaking to Anthropic about the university's adoption of Claude, Rubin drew on personal experience as a teacher: he had already changed assessment in the classes he teaches and said of the result, "It works."